**Finding the offending row in a rejected batch**

*Batch rejected for `fallbacks`. Huge input. How do I locate the culprit without scanning by hand?*

The Claude API's 400 `invalid_request_error` identifies it in two ways:

```text
requests[{index}] (custom_id='{custom_id}'): The `fallbacks` parameter is not supported for batch requests.
```

`{index}` is the request's position in the batch, and `{custom_id}` is that request's `custom_id`. A message starting `requests[212] (custom_id='invoice-88')` tells you to search your input for `invoice-88`.

Delete `fallbacks` from that request, and check the others before resubmitting: the field belongs to server-side fallback (beta), which batches don't support, and any request that still sets it gets the whole batch rejected. Refused batch requests are retried separately.